A recruiting-software vendor offers a Claude-powered screening assistant to many employers. One employer will hold its own S3 bucket and asks whether the access it grants could also be used for calls made on behalf of other employers.

The answer depends on `UserProfileId`, a parameter of the Enterprise Frontier Safeguards (EFS) CloudFormation template. It is empty by default. In that state the roles accept the calls Anthropic makes for the entire organization named by `OrganizationId`, which can include the vendor's other customers. With a value, they accept only calls made for that one customer.

A bucket for one customer of a company that offers Claude to its own customers must not be deployed without it. The vendor holds the ID, which begins with `uprof_`. It goes at the end of the deploy command, for example `UserProfileId=uprof_011CZkZCu8hGbp5mYRQgUmz9`. If the file already has a value written in, the command passes that same value.